**Just saved a setting? Hold off on linking**

You have picked a default workspace for your app in the Linked billing beta on Claude Platform, clicked **Save**, and want to link a customer. Wait a few minutes first, counting from the most recent change you saved. Settings saved in the Claude Console can need that long to arrive at the authorization server involved in linking, `auth.claude.com`.